Policy, observability, verification, and feedback-driven improvement govern every agent run in Conductor, which Cresta designed to be the control plane for agent development in customer experience (CX). That upper layer contributes Cresta's own CX workflows, tools, and domain context. The open-ended development work underneath, meaning context gathering, tool calls, writing and running code, and adapting to results, goes through a general-purpose execution harness. The harness Cresta uses is the Claude Agent SDK.